`ANTHROPIC_BASE_URL`, `ANTHROPIC_API_KEY` and `ANTHROPIC_AUTH_TOKEN` must be unset in your terminal before you restart a self-hosted Claude Managed Agents Docker Compose stack after a full disk. If they remain, Compose hands their values to the server, which applies them to model calls. Stacks with extra Compose files also need every file listed in `COMPOSE_FILE`, counting `docker-compose.yml` and any `docker-compose.override.yml`:

```bash
unset ANTHROPIC_BASE_URL ANTHROPIC_API_KEY ANTHROPIC_AUTH_TOKEN
export COMPOSE_FILE=docker-compose.yml:docker-compose.egress.yml
```

The file list above is an example. Export a custom project name, if you have one, as `COMPOSE_PROJECT_NAME`.